**If Safety Cases are delivered to our own bucket, is that the only copy in existence?**

It isn't. Under Enterprise Frontier Safeguards (beta), Anthropic keeps its own record of Safety Correspondence regardless of where your Safety Cases are delivered. Safety Correspondence means Safety Cases, Safety Notices, and your Safety Case Responses. Authorized Anthropic personnel can read that record.

The record holds no prompts and no responses. Choosing customer-owned storage therefore gives you Safety Cases in a bucket in your cloud account, while Anthropic's record of the correspondence exists alongside it.